**Q: Our busy #design channel only wants Claude when someone explicitly calls on it. Which field controls that through the API?**

That's `reply_mode`, the setting for how Claude takes part in a Slack channel in the Claude Tag API (beta, Claude Enterprise organizations only). Send it as an object in the `settings` of an Update Slack Channel request:

```json
{"settings": {"reply_mode": {"type": "mention_only"}}}
```

In claude.ai the option reads **Only when @-mentioned**, and Claude then replies when a person @-mentions it. Expect two exceptions. Inside a thread that Claude is already part of, it can reply with no mention. In a code channel, meaning one started from another channel, it also answers a person's messages untagged.